While debugging an inventory agent for a bicycle shop, Lucia reads a log full of tool calls. Some seem to come straight from the model and others seem to be triggered by something running on the server. She wants her log to show who started each one.

The Claude beta Messages API describes this with `BetaToolUseCaller`, which says which party invoked a tool call: the model directly, or a server tool on its behalf. It is a union of three types, `BetaDirectCaller`, `BetaServerToolCaller` and `BetaServerToolCaller20260120`. The information arrives in the `caller` field of tool use blocks, for example on `BetaComputerKeyToolUseBlock`, and the general `BetaToolUseBlock` accepts the same three types there. Since `caller` is optional, Lucia's logger checks whether the field is present before reading it.